The Enginy plugin in the Claude marketplace, a tool for B2B prospecting and campaigns, says in its listing that it covers two moments around a campaign. Before an import, it shows credit estimates. After launch, it tracks replies. The same listing also gives a direct instruction about outreach: "Include an unsubscribe option in every cold email and honor opt-outs."